Same tools, same MCP servers and same skills, but a new model and no system prompt: one Claude Managed Agents session can be set up this way from an agent's latest version. The three settings to keep are left out so that they are inherited, the model gets the value `claude-opus-5-6`, and the system prompt is sent as `None`. The Python SDK expresses this with the `agent_with_overrides` form of the `agent` argument.

```python
session = client.beta.sessions.create(
    agent={"type": "agent_with_overrides", "id": agent.id,
           "model": "claude-opus-5-6", "system": None},
    environment_id=environment_id,
)
```